**The beta header as the only report of a downgrade drop**

The preserved-thinking beta header must be on for the Claude API to report `thinking` blocks dropped in a downgrade, meaning a switch to a model unable to read them, such as Claude Fable 5.1 to Claude Fable 5. Each dropped block gets an entry:

```
{"type": "thinking_dropped", "reason": "model_binding_mismatch", "path": ...}
```

No diagnosis header accompanies it. That header is part of the prefix check, which concerns edited histories, whereas this drop comes from the model check.